# Planning memo: work needed before the Go agent can use Claude Opus 5.6

**Situation.** Our Go service drives a desktop through Claude's computer use tool, version `computer_20251124` (beta), on Claude Opus 4.8. That pairing keeps working untouched, since Claude Opus 4.8 is listed for that version. Claude Opus 5.6 is different: it takes the `computer_toolset_20260801` toolset and not our version. The upgrade has to land before the model switch, and its changes ship together in one release.

**Client layer (small).** Remove the `Betas` setting and move the Messages API call from the beta namespace to the standard client. C# uses the same `Betas` spelling; the equivalents are `.addBeta()` in Java, `.add_beta()` in Rust and `betas` in the other SDKs.

**Dispatcher (medium).** Today we switch on `input.action`. The toolset removes that field and names the action, called a member, in the block itself, for example `"name": "left_click"` with `"toolset_name": "computer"`. We route on the pair. Remaining inputs such as `coordinate` need no change. Every `tool_result` we send for a member call echoes `"toolset_name": "computer"` and is restricted to `text` and `image` content.

**Keyboard handler (small, easy to overlook).** The `key` member has an optional `repeat`, from 1 to 100. Our decoder discards unrecognized fields, so it would send one keypress however many Claude requested.

**Image pipeline (medium).** An image above the model's limits is rejected under the toolset, with no automatic downscale, and this covers zoom images as well as screenshots. We add a resize step before returning either kind, and we keep converting Claude's coordinates back to screen space.

**Estimated separately.** The `tools` entry, the zoom default, multi-action turns and option moves belong to the same release.